Picture a custom tool that creates a directory and another that lists its contents. When `claude-sonnet-5-6`, called through the Claude API, asks for both within one turn, the listing cannot succeed until the creation is done. A developer who wants fewer of these mixed batches can tell Claude which calls belong together. The wording for that purpose is "Only batch tool calls that are independent of each other.", and its place is the system prompt.